The exit multiple method is the alternative way of calculating terminal value in the dcf-model skill of Anthropic's anthropics/financial-services repository, where the perpetuity growth method is the preferred one. It multiplies the last projected year's EBITDA (earnings before interest, taxes, depreciation and amortization) by a multiple drawn from industry comparable trading multiples or precedent transaction multiples. The skill gives 8-15x EBITDA as the typical range.

```
Terminal Value = Final Year EBITDA × Exit Multiple
```